**claude.ai wants me to click "Confirm and create key" after I already clicked Create. My previous Enterprise Admin API key didn't ask. What's different?**

The scopes are. When you create an Enterprise Admin API key for a Claude Enterprise organization and it has the `delete:compliance_user_data` scope, the flow has one more click: **Create**, followed by **Confirm and create key**. A key without that scope needs only **Create**.

The rest of the process is the same. You start from **Create key** in the **Keys** section of the claude.ai API settings page (**API** under **Organization settings**), and you finish by copying the secret, which starts with `sk-ant-api01-` and is displayed in full only once.